Two kinds of flagged session can produce no risk detection email on a self-hosted Claude Managed Agents server. One is a session that you dismissed, which gets an email only when a later review flags it once more. The other is a session that a daily check found before email was configured. Configuring email afterward doesn't bring a message for it, because risk detection never emails about sessions found while the server lacked `mail` settings.